**Plain inner class as my response type for Claude structured outputs in Java. Fine or not?**

Not fine. The Claude Java SDK turns JSON responses into instances of your class with the Jackson Databind library (`com.fasterxml.jackson.databind`), and Jackson can't instantiate non-static inner classes. A class nested inside another one without the `static` keyword therefore can't serve as your schema class.

You have two valid options. Either declare the schema class as a top-level class, or keep it nested and mark it `static`:

```java
static class BookList {
    public List<String> books;
}
```

In both forms, Jackson is able to create the instance when the SDK deserializes Claude's structured response.